A score of 90.4% on the baseline agent loop was enough to remove one setting from consideration before the last round of latency testing. The quality bar required 95% of tasks correct, and switching prefetch or bigger pages on was not expected to make up a shortfall that large. For this reason the 32-setting test in the Claude latency optimization cookbook, published November 2, 2026, included Haiku 5.5 only at medium and high effort and excluded Haiku 5.5 at low effort.